**Q: I assumed that when Claude wants a tool, the response holds only the tool call. I'm following the Wolfram Alpha cookbook example, so can I just take the first content item?**

No, the first item isn't the call. In the example output of the Claude Cookbook recipe "Using the Wolfram Alpha LLM API as a tool with Claude" (April 3, 2024, Anthropic Python SDK, model set to `claude-haiku-5-5`), the initial response with stop reason `tool_use` has two content blocks. A block of type `text` comes first, with Claude's reasoning wrapped in `<thinking>` tags. The block of type `tool_use`, which is the actual request to run `wolfram_alpha`, comes second:

```
ContentBlockToolUse(id='toolu_011CkyJcwahqGaL513uFhdYJ', input={'search_query': 'square root of 1764'}, name='wolfram_alpha', type='tool_use')
```

To find the call, look for the block whose type is `tool_use`.